Whether an Anthropic TypeScript SDK call succeeds or throws, the application span around it should be ended, which is why `span.end()` belongs in a `finally` block. The example sends a `user.message` event to a session through the beta `client.beta.sessions` interface while the span is active, so the SDK span nests beneath it. The wrapper is OpenTelemetry's `tracer.startActiveSpan`, with `trace` from `@opentelemetry/api`.

```typescript
const tracer = trace.getTracer("my-service");

await tracer.startActiveSpan("summarize_issues", async (span) => {
  try {
    await client.beta.sessions.events.send(session.id, {
      events: [
        { type: "user.message", content: [{ type: "text", text: "Summarize the open issues" }] },
      ],
    });
  } finally {
    span.end();
  }
});
```